**What are my options for structuring a feature on Claude?**

*I'm adding Claude to our helpdesk to draft ticket replies. Is there more than one way to put this together, or do I just call the API?*

There are three shapes to choose from on Claude Platform. The smallest is a single request. The middle option is a workflow, which is several requests run in an order your own code fixes. The largest is an agent, which selects its own steps as it goes.

The trade-off runs the same way across all three. Building more often gets you better results, but it also tends to raise your cost and make your customers wait longer for their reply. Decide how much to build before you write any code.